**Declining the approval dialog from a Claude apps gateway**

*I'm new here. Claude Code showed me a security dialog about settings from my company's gateway. If I say no, can I keep working without those settings?*

Declining ends the session. When a developer declines the approval dialog for a Claude apps gateway managed policy, Claude Code exits that session rather than applying the policy, so you can't continue in it with the settings skipped.

The dialog appears because the policy's settings arrive over the network. Claude Code asks for your approval before it applies certain ones, such as `hooks`, shell-execution settings like `apiKeyHelper` and `statusLine`, and proxy or base-URL environment variables. If an environment variable is what needs approval, the dialog names it.